`handleMeetingEnded(payload)` is the handler for the `meeting.ended` webhook event in the minutes-calculation guide of the partner-built Zoom plugin (anthropics/knowledge-work-plugins). It takes `object` out of the payload and inserts a billing record into the database. Eight fields are stored: `id`, `uuid`, `topic`, `host_id`, `start_time`, `end_time`, `duration` (saved as `durationMinutes`) and `participant_count`.

```javascript
// Store in database for billing
async function handleMeetingEnded(payload) {
  const { object } = payload;
  
  await db.meetings.insert({
    meetingId: object.id,
    uuid: object.uuid,
    topic: object.topic,
    hostId: object.host_id,
    startTime: object.start_time,
    endTime: object.end_time,
    durationMinutes: object.duration,
    participantCount: object.participant_count
  });
}
```